A technical writer named Priya fixed three confusing paragraphs in the Model Context Protocol (MCP) documentation and answered a newcomer's question, but she has never written protocol code. She wonders whether she needs to apply or pass some test before she counts as part of the project.

She already does. SEP-2148, the MCP Contributor Ladder (a Specification Enhancement Proposal of type Process, created 2026-01-15, with Final status), defines Contributor as the first role, and it has no formal requirements. Anyone who has contributed to MCP in any form holds it. The listed examples are opening issues or discussions, submitting pull requests, participating in working group discussions, improving documentation and helping other community members. Priya's documentation fixes qualify on their own, and so does her help to the newcomer. The role applies immediately, with no waiting period.